Sorting by importance seemed like enough protection. A developer building a seating assistant for a stadium ticket office put the newest orders first in the tool's reply, assuming that an oversized reply would simply lose its tail. On a sold-out match day the reply hit about 11 MiB, and the assistant had no orders at all.

The assistant runs on self-hosted Claude Managed Agents and gets orders from a Model Context Protocol (MCP) server, a service that gives agents tools for other systems. Above 8 MiB, the self-hosted server doesn't trim an MCP response. It refuses it, and the model reads an error rather than the tool's result.

Shortening is what happens to long results that are accepted: up to 8 MiB is stored, and the model might read only part. The fix is on the tool's side, for example returning orders one stand at a time.